The enforcement fields of a Claude Platform user profile are `enforcement_status` and `enforcement_actions`. They describe the open restrictions and bans that Anthropic has placed on the profile, and both come with each profile in a create, retrieve, update, or list response. One platform has an exception: on Claude Platform on AWS, the two fields don't always report actions.